**`/compact` and idle compaction with auto-compact off**

`/compact` is Claude Code's manual command for compacting a conversation, and it keeps working while auto-compact is off. Idle compaction is different: turning auto-compact off also turns idle compaction off. Auto-compact is the feature that compacts automatically when context approaches the auto-compact window, and the `autoCompactEnabled` setting controls it. This configuration disables auto-compact and idle compaction while leaving `/compact` available:

```json
{
  "autoCompactEnabled": false
}
```